# Worked example: the ROI of a call-prep skill in Claude Enterprise

A skill represents a repeatable workflow, such as prepping a sales call, so its cost can be compared with what the workflow is worth. Here an admin evaluates a call-prep skill.

**Step 1: get the numbers.** The Skills view in Claude Enterprise Analytics lists users, cost per use and total uses for every skill in the organization, and can be filtered by group or product surface. The admin exports the skills table to CSV. Assume it shows a cost per use of $0.90 and 500 total uses.

**Step 2: estimate value.** Each skill gets a rough value per run, for instance the employee time it replaces. The sales team puts call prep at about $20.

**Step 3: compute net value.** Analytics doesn't currently do this calculation, so it happens in a spreadsheet:

```
net value = (value per run − cost per use) × total uses
          = ($20.00 − $0.90) × 500
          = $9,550
```

**Step 4: see who produced those uses.** To break the total down by person, the admin turns to the skills endpoint of the Claude Enterprise Analytics API and adds this parameter:

```
group_by[]=user_id
```

The response has one row per user per skill, which reveals who runs call prep and how often. The plugins and connectors endpoints accept the same parameter, so the admin can also confirm which team members actually invoked a plugin that was rolled out to them. All three endpoints can group by RBAC (role-based access control) group or product surface as well, or filter to a single skill, plugin or connector by name.